**Champions in a Claude rollout**

Champions are enthusiastic adopters who help drive peer adoption of Claude across their teams. They take part in the pilot if the organization runs one, test workflows, demo at workshops, maintain plugins (packages of skills and connectors) and drive adoption within their departments. Champions and power users build the workflows for their teams. Admins and other rollout leaders concentrate on strategy, champion selection and enablement.